**I'm building my first Claude Code plugin, and the `author` value in my `plugin.json` doesn't seem to take effect. How do I find out why?**

The field may be malformed and therefore ignored. Claude Code 2.1.326 (November 16, 2026) added a note for this case: when a malformed `plugin.json` field such as `author` or `homepage` is ignored, the note appears in two places. Inside a session, open `/plugin`. From your shell, run:

```bash
claude plugin list
```

If the note appears for your plugin, correct the malformed field in `plugin.json` and check again. `author` and `homepage` are examples, so other malformed fields can trigger the note as well.